Five percent of the line or a fixed floor, whichever of the two is greater, is the default materiality threshold for deciding whether a financial line's variance needs written commentary. It is only a default, since the instruction to Claude is to apply the value provided by the firm. Both the default and that instruction come from the variance-commentary skill in Anthropic's GitHub repository anthropics/financial-services.